A mismatch between organizations can stop two actions in Claude Code. If a session runs on a `CLAUDE_CODE_OAUTH_TOKEN` taken from the shell while the saved login belongs to another organization, Claude Code refuses that session for both. The two actions are pressing ← and running the `/background` command, and the refusal was introduced in version 2.1.337.